# How to pick audio values for a Zoom RTMS stream

Zoom RTMS delivers audio, video, screen share, transcript and chat data from server to client, and it describes media settings with numeric enums. The RTMS data types reference in the Zoom plugin for Claude (`partner-built/zoom-plugin` in `anthropics/knowledge-work-plugins`, file `skills/rtms/references/data-types.md`) lists those numbers. Four enums shape an audio stream.

**Step 1: Decide how voices are delivered.** `MEDIA_DATA_OPTION` value 1, `AUDIO_MIXED_STREAM`, combines all audio into one stream. Value 2, `AUDIO_MULTI_STREAMS`, gives per-participant audio. The enum's other two options are for video: 3 `VIDEO_SINGLE_ACTIVE_STREAM` follows the active speaker, and 4 `VIDEO_SINGLE_INDIVIDUAL_STREAM` carries one manually selected participant.

**Step 2: Choose a codec.** In `MEDIA_PAYLOAD_TYPE`, 1 `L16` is uncompressed PCM. The compressed choices are 2 `G711`, 3 `G722` and 4 `OPUS`.

**Step 3: Set the sample rate.** `AUDIO_SAMPLE_RATE` counts from zero:

| Value | Name | Rate |
|---|---|---|
| 0 | SR_8K | 8000 Hz |
| 1 | SR_16K | 16000 Hz |
| 2 | SR_32K | 32000 Hz |
| 3 | SR_48K | 48000 Hz |

**Step 4: Set the channel count, then check it against step 2.** `AUDIO_CHANNEL` 1 is `MONO`, the default. Value 2 is `STEREO`, and the reference flags it "Only with OPUS codec!" A stereo choice therefore needs payload type 4, and a stream that uses `L16`, `G711` or `G722` stays mono.

As an illustration, per-participant uncompressed audio at 16000 Hz uses data option 2, payload type 1, sample rate 1 and channel 1.